**Q: I've been poking around the Claude API's organization endpoints, and I think the same call both puts a custom rate limit on a workspace and takes it off again. Have I got that right?**

Yes. The Claude API endpoint Set Workspace Rate Limits does both jobs: it sets rate-limit overrides, and it clears them. It is a `POST` request with two path parameters, `{workspace_id}` and `{rate_limit_id}`:

```
POST /v1/organizations/workspaces/{workspace_id}/rate_limits/{rate_limit_id}
```

Its scope is one rate-limit group in one workspace, so a call changes the overrides for that group only. To view a workspace's rate limits, use the companion endpoint List Workspace Rate Limits, `GET /v1/organizations/workspaces/{workspace_id}/rate_limits`.